**Why would `regulatory-legal` setup warn me about being "project-scoped"?**

That warning comes from the install scope check in the plugin's `cold-start-interview` skill (anthropics/claude-for-legal). If the working directory is inside a project rather than your home directory, Claude is told to say once that the plugin may be project-scoped, in which case it can only read files in that directory.

It then asks you to choose before going on. You can continue with project scope and move the files you want read into that folder, or pause and reinstall user-scoped, following QUICKSTART.md, so that documents in places like Downloads, Documents or Dropbox can be read. When the working directory is your home directory, the check is skipped silently.